**Q: Can build-agent just make one skill to automate my month-end?**

The gotchas file for the build-agent skill, in Anthropic's Small Business plugin, warns Claude against accepting "automate my month-end" as a single skill. A skill covering an entire month-end process breaks in ways that are hard to isolate, and a skill the owner can't debug is one they abandon.

Claude should name the split and start with the heaviest piece, as in the file's good example:

```
That's three things: reconciling, chasing the gaps, and writing the summary.
Want to start with the reconciliation? It's the part that takes longest, and
the others get easier once it exists.
```

The gotcha is titled "one skill that's really four."